**How an admin turns live sharing on or off in Claude Data**

Live sharing in Claude Data changes who can see a dashboard's results. When a person shares a dashboard, others in the organization who open it see results drawn from that person's connections. Viewers do not need access to the underlying data source, and only the queries that the dashboard needs are covered.

**1. Work out the starting state from the plan.**
- On a Team plan, live sharing is on by default. So are certified queries, the official queries that a data team has approved and certified.
- On an Enterprise plan, live sharing stays off by default.
- In an organization that turned live sharing on during the beta, it remains on.

**2. Open the settings.** Go to Organization settings > Artifacts. The controls for Claude Data and for live sharing are both there.

**3. Pick the control that matches the goal.** One setting turns Claude Data on or off, and admins can change it at any time. Live sharing can be turned on or off separately in the same place.

An Enterprise admin whose organization never enabled live sharing in the beta, and who now wants colleagues without data source access to see results in shared dashboards, turns live sharing on. A Team admin who wants to keep Claude Data but not live sharing turns off live sharing alone and leaves Claude Data on.